**Calls blocked by a failing hook on a Windows PC without Git (Claude Desktop)**

If calls are blocked on a PC that lacks Git for Windows, in a third-party Claude Desktop deployment on v4.29.0 (2026-10-27), a failing hook may be the cause. That release made a failed `PreToolUse` or `PermissionRequest` hook with `"shell": "powershell"` block its call unless the hook has `args` or `"onFailure": "continue"`. A hook that was really written for Bash needs four steps:

1. Remove `shell` from the hook.
2. Add `"onFailure": "block"` so that it keeps blocking.
3. Install Git.
4. Reopen Claude.